Parcel quotes on a PHP courier site come back from internal code as an associative array, and combined weights come back as numbers. The developer is unsure how to hand either one to Claude.

With the beta tool runner in the Claude PHP SDK, each `BetaRunnableTool` has a `run` closure that executes when Claude calls the tool. The closure receives Claude's input as an array, so a parameter is read as `$input['a']`. It returns a string, which becomes a single text content block. Structured data is therefore encoded with `json_encode`, and numbers are cast.

The `run` argument for the quote tool:

```php
run: fn (array $input): string => json_encode([
    'price' => '9.50',
    'service' => 'next day',
]),
```

And for a tool that adds two weights, `a` and `b`:

```php
run: fn (array $input): string => (string) ($input['a'] + $input['b']),
```